"I set the environment variable to Haiku, so why is my test-writer on Sonnet?" asks Daniel, a backend developer. His helper's file contains `model: sonnet`, and his environment has `CLAUDE_CODE_SUBAGENT_MODEL` set to `haiku`.

Claude Code resolves this conflict with a fixed order for subagents, the specialized assistants Claude delegates to. It takes the first of these that sets a model:

1. The per-invocation `model` parameter, which Claude can pass as it starts the subagent.
2. The `model` field in the definition, where `inherit` also counts as a setting.
3. The `CLAUDE_CODE_SUBAGENT_MODEL` environment variable.
4. The main conversation's model or, for a nested subagent, the model of the subagent that spawned it.

Daniel's field ranks above his variable. If he removes the `model` line and Claude passes no parameter, the variable decides.